Three detailed points, with an optional fourth, carry the analysis on the first page of an equity research initiation report in Anthropic's equity-research plugin. Each pairs a bold header stating the main point with 3-5 sentences of detail that use specific numbers, comparisons and analysis. The marker is the ■ character, as in this pattern:

```
■ **[Second Topic Header].** [3-5 sentences of detailed explanation...]
```

The format is set by the initiating-coverage skill's report template in the anthropics/financial-services repository.